**Getting a yes before money is spent**

Claire manages an office and is evaluating an AI trip planner for her team. She is happy for it to look up flights, but she doesn't want a booking made until a person has agreed to it.

In a multi-server Model Context Protocol (MCP) workflow, confirmation can come from two places. The AI application requests the user's approval where necessary as the model moves on to actions such as booking, adding a calendar event or sending email. A server can also ask the user directly through elicitation, the mechanism by which a server requests confirmation from the user.

A Travel Server's `bookVacation` tool, which books the flights and hotel, asks the user to confirm the booking this way. In protocol version 2026-07-28, the client's request lists elicitation among its capabilities in `_meta`:

```json
"io.modelcontextprotocol/clientCapabilities": { "elicitation": {} }
```